An accountant's assistant ends each client's monthly summary with a line about staying careful with spending, and no client has ever acted on it. The P&L (profit-and-loss) narrative example in the month-end-prep skill of Anthropic's Small Business plugin closes differently, with a watch list: a numbered set of things to track next month. It says this list should be specific and actionable, not generic advice such as "keep an eye on expenses."

The sample's "Watch list for April," written for a candle maker's March 2024 results, has three items:

1. Whether the post-launch slowdown stabilizes or continues.
2. Beeswax pricing, with the advice to "lock in a rate if you can."
3. USD 2,800 in deposits from the Petal & Bloom wholesale order, which hasn't shipped yet and isn't revenue until delivery.

Each item points to a particular trend, cost or amount in that business.